An infrastructure engineer at a research lab has prepared a container setup for a data-cleaning agent. He needs every run of that agent to start in this setup rather than in one that a colleague chooses by hand.

With the Claude API's beta Managed Agents, the container configuration lives in an `environment`, and a deployment points to it. When he calls Create Deployment (`POST /v1/deployments`), he passes the environment's ID in `environment_id`:

```json
{"environment_id": "YOUR_ENVIRONMENT_ID"}
```

That environment then defines the container configuration for the sessions created from the deployment. The parameter is a required string of 1 to 128 characters. It carries only the ID, not the configuration itself, and it sits in the body beside the other required parameters, `agent`, `initial_events` and `name`.